**Matching the Python client to the Bedrock endpoint**

A craft brewery wants Claude to draft tasting notes for its can labels. The person who manages its Amazon Bedrock account sent the developer a single line: "Use `InvokeModel` on `bedrock-runtime` for now; we may move to `bedrock-mantle` later."

That line settles which class to import. The Anthropic Python SDK has one client per Bedrock endpoint. `AnthropicBedrock` works with the `InvokeModel` API on `bedrock-runtime`, so it fits today:

```python
from anthropic import AnthropicBedrock
```

If the brewery later moves to the `bedrock-mantle` endpoint, the matching client is `AnthropicBedrockMantle`:

```python
from anthropic import AnthropicBedrockMantle
```

The move would not call for a second install. Both classes are part of the base `anthropic` package, and the same pip extra brings in the dependencies for either one:

```bash
pip install "anthropic[bedrock]"
```